**`agent.tool_result` after a disallowed `web_fetch` call**

`agent.tool_result` is the session event that shows the outcome when an agent in Claude Managed Agents (beta header `managed-agents-2026-04-01`) calls `web_fetch` on a URL that the tool's domain list does not allow. The event has `is_error: true`, and its content names the error code `url_not_allowed`. The agent receives this as an error result. `web_search` handles its own domain list in another way: it omits the results that the list does not allow from what it returns.